To see brand enforcement in practice, with before/after examples organized by content type, the file to read is `references/before-after-examples.md`. For an explanation of the tone-by-context matrix, the "We Are / We Are Not" table structure and the "voice constant, tone flexes" model (constant voice, adjustable tone), the file is `references/voice-constant-tone-flexes.md`. These are the two reference files of brand-voice-enforcement, a skill in Tribe AI's Brand Voice plugin for Claude Cowork.